# Worked Example: Connecting an EFS Bucket in the Claude Console

Priya is an Organization Admin at a software company that Anthropic has approved to offer Enterprise Frontier Safeguards (EFS) to its customers on Claude Platform. The terms are accepted, and she is working in the organization that carries customer traffic.

**She checks whether the step applies.** Connecting a bucket and creating the EFS workspace can both be skipped when all customers hold their own key and bucket. Under the path her company chose, not all of them do, so she needs to complete both steps.

**She verifies access.** On the Console's Programs page (platform.claude.com/settings/programs) she sees no **Configure** button on **Enterprise Frontier Safeguards**. A reload several minutes later shows it, which tells her the organization now has EFS access.

**She waits for key access.** Her company has opted to use a customer-managed key, although EFS does not require one. With **Organization** selected on the Data retention page, **Encryption keys** is absent. Key access can lag by a day, so she neither registers the key nor creates the workspace yet. It appears the next morning. Had it still been missing after a day, she would have asked her account team or support.

**She picks a suitable bucket.** It can receive both Transcripts (prompts and responses in readable copies) and Safety Cases. That matters because requests carrying a user profile ID would otherwise yield no Safety Cases for her company.

**She connects it.** Keeping **Organization** selected at the top of the Data retention page, she follows **Connect storage** under **Storage destinations**. Her cloud team joins her, since part of the setup is done in the company's cloud account.